In Claude for M365, Stop and a timeout both end Claude's wait for Office. Neither one ends a step that Office has already started, so the app carries on running it. A timeout is what Claude reports when a step reaches its wait limit. After one, give Office time to respond, save your file, and then ask Claude for a smaller step.